A university library wants short abstracts for thousands of scanned theses. Nobody is waiting on any single result, yet the developer's script sends the theses one at a time to Claude Fable 5 and the grant covering the work is small.

At base rates, Claude Fable 5 (`claude-fable-5`) costs $10 per million input tokens and $50 per million output tokens. If the collection comes to 20 million input tokens and 2 million output tokens, the bill is $200 plus $100, or $300. Submitting the same work through the Batch API earns a 50% discount that applies to input and output alike. That makes the effective rates $5 and $25 per million tokens and cuts the total to $150. These figures are specific to Claude Fable 5, a legacy model; other Claude models have their own base prices.